Mei, a software engineer, is about to hand back her Linux workstation. She assumes her repositories will travel along with her coding history in Claude.

They won't. The export zip file from Claude Desktop for Claude for Government includes the history of Code sessions in the date range she selects, archived ones included, but not their folders. Before she imports, Mei copies each folder she works in to the same place on the new computer, opens it in Code, and selects **Trust workspace**. Then she imports the zip file.

There's one more catch. A Code session started without choosing a folder doesn't move at all, so she needs to save the files she wants from those sessions before giving up the old workstation. The move requires her organization's permission, Claude Desktop 6.6395.0 or later, and the same operating system on both computers.